**Ported from TypeScript to Python: does a broken sandbox still stop the run?**

In our TypeScript Agent SDK service we never set `failIfUnavailable`. I copied the same sandbox settings to the Python Agent SDK and expect identical behavior when the sandbox can't start. Is that safe to assume?

**Answer:** No, because the defaults differ. In the TypeScript SDK, `failIfUnavailable` defaults to `true`. The Python Agent SDK's default is to carry on: when an enabled sandbox fails its startup check, commands run unsandboxed, with a warning on stderr. This can matter on Linux, where the sandbox needs tools like `bubblewrap` and `socat`. To make the Python version stop instead, add the key yourself:

```python
sandbox_settings = {
    "enabled": True,
    "failIfUnavailable": True,
}
```

With that setting, `query()` raises a `ResultError` when the startup check fails.